The session tool runner, the helper in the Python, TypeScript and Go SDKs that runs Claude Managed Agents custom tools, makes no approval decisions. Each call marked `ask` is allowed or denied by your own event loop, and `ask` can come from the `auto` permission policy as well as from `always_ask`. The runner follows the first confirmation that a call receives and does not care who sent it. API credentials within the agent's reach would therefore let the agent approve its own call, so keep them away from it.